The Zoom plugin's troubleshooting guide for Contact Center, titled "Common Drift and Breaks", gives three numbered verifications for a rejoin flow that fails. First, verify the platform URL and deep link configuration. Second, verify the admin rejoin settings. Third, verify the rejoin handler wiring. The plugin is a partner-built Claude plugin for planning, building and debugging Zoom integrations, published in the anthropics/knowledge-work-plugins repository.